**Q: A colleague just published a plugin to our marketplace on gitlab.com. I assume I need to update the marketplace by hand before Claude Code can install it?**

That manual step went away in Claude Code 2.1.232. The install command refreshes the marketplace first, so a newly published plugin installs without a separate marketplace update:

```
/plugin install plugin@marketplace
```

GitLab hosting is covered too. Version 2.1.232 added GitLab support to plugin marketplaces, which means a bare `gitlab.com` repository URL clones the way a `github.com` URL does. URLs with nested subgroups are included. If the clone fails on authentication, the hint names your actual git host.